D7, the "Prevent recurrence" discipline of an 8D (eight-discipline) report, is described in the 8D reference of the root-cause-capa skill in Claude for Manufacturing as "the change that means the mechanism cannot reach a part again." The mechanism here is the failure path that produced the problem. Three examples illustrate the idea: incoming hardness verification on the material involved, a controlled-print process, and a calibration alarm that actually fires. Each one is a change to the system, not a repair of the parts already affected.